Everything at a ferry operator runs through Claude Platform on AWS. A developer there is speeding up a timetable assistant by having Claude check all sailings in one script, and has penciled in Claude Mythos 5 after hearing a colleague praise it.

The technique is programmatic tool calling: Claude writes code that calls the sailing tool inside a code execution container, using the Messages API with code execution tool version `code_execution_20260120` or later. The model choice needs to change, because Claude Platform on AWS lists no Claude Mythos model for this feature.

Its list is the shortest of the four supported platforms, at 15 models: Claude Fable 5.2, 5.1 and 5; Claude Opus 5.6, 5.5, 5, 4.8, 4.7, 4.6 and 4.5; Claude Sonnet 5.6, 5.5, 5 and 4.6; and Claude Haiku 5.5. The developer selects one of these.